Whether Claude should ask the owner about a bill depends on the evidence, as two invented cases show. A four-line supplier invoice needs no question when vendor history and the job references printed on its lines agree, and its freight is allocated to the job whose materials it carried. A large first bill with one vague line is different: the owner receives it with a proposed code and a note that the vendor is new, has no history, and billed an amount large enough to matter. The pair forms the worked example in the coding rules of the ap-processor skill in Anthropic's small-business plugin.